**How quickly do I need to look after a test tool call on a Claude Enterprise MCP tunnel, and how do I spot that call in the log?**

Run the search within 2 minutes of the call. On Helm (substitute your install name if it isn't `mcp-tunnel`):

```bash
kubectl -n mcp-tunnel logs -l app.kubernetes.io/component=gateway \
  -c mcp-proxy --prefix --tail=-1 --since=2m | grep "request completed"
```

On Docker Compose, from the deployment directory:

```bash
docker compose logs --since 2m mcp-proxy | grep "request completed"
```

Your line is the one whose `request_host` is the connector's hostname. With several clusters or hosts, read the log on each and repeat the call until every one shows a new line, unless your procedure names the install to test. Research preview tunnels need release 3.0.0 or later.